SEP-2322, titled Multi Round-Trip Requests, resolves a piece of session-bound state that is described in SEP-2567, the Model Context Protocol (MCP) proposal created on 2026-03-11. When a tool call triggered an `elicitation/create` or `sampling/createMessage` round-trip, the server had to match the eventual response to the original in-flight tool call, and the state for that match lived implicitly in the session. SEP-2322 carries this correlation state explicitly through the request/response cycle, so SEP-2567 regards the issue as already addressed.